**Q: Habit of mine: I type "fix the login thing," then remember requirements one message at a time. Does that cost anything with Claude Sonnet 5?**

It tends to. When an ambiguous or underspecified coding task reaches Claude Sonnet 5 piece by piece over several user turns, token efficiency tends to drop, and sometimes performance does too. Collect those requirements before you send anything. A clear, accurate, well-specified description upfront can help maximize the model's autonomy and intelligence while minimizing extra token usage after user turns. For your login fix, the first message would say what is broken, what outcome you want and why, and which constraints apply, such as files that should stay unchanged.